A WIF access token, the short-lived credential that Claude Platform's Workload Identity Federation issues in exchange for an identity provider's JWT, is scoped to one workspace at the moment of the exchange. With the Anthropic SDK, `ANTHROPIC_WORKSPACE_ID` names that workspace by its `wrkspc_...` ID. Editing the variable later leaves the existing token's scope as it was. To act in the newly named workspace, the workload has to perform another exchange.